To keep data, compute environments and agents on the machine that already holds the data, a scientist installs the software there, whether that machine is a laptop, a lab Linux box, an HPC login node or a cloud VM. If the app's daemon (its background process) runs on a remote machine, an SSH tunnel links it to the browser on the scientist's laptop. This is how Anthropic's Claude Science is deployed.